# Forum answer: "We resell Claude API access. Can one customer's misuse affect all the others?"

**Question.** Hundreds of small businesses send requests through our Anthropic organization. If one of them triggers safety enforcement, we would like the action to land on that business. We also want to know when it happens.

**Answer.** User profiles, launched on October 20, 2026, address your first concern. They let you tell Anthropic which end customer each API request is for. For a reseller, or an operator of a platform or gateway, a safety enforcement action can then apply to that one customer instead of the entire organization. You work with profiles through the `/v1/user_profiles` endpoints, which the SDK and the `ant` CLI supported from launch.

For finding out, two mechanisms arrived a day apart.

*Look it up.* On October 21, profiles gained the `enforcement_status` and `enforcement_actions` fields, which show whether Anthropic has restricted or banned that customer. To collect every profile with an open restriction or ban, list your profiles with the `enforcement_status[]` filter.

*Get told.* On October 20, the Admin API added organization webhooks. You register a webhook endpoint through `/v1/organizations/webhooks`, and there are two event types: Anthropic restricts or bans one of your user profiles, or the restriction or ban ends. The second event is the one that tells your support staff a customer is clear again.

Plan for two conditions on webhooks. They were released in beta and need the `webhooks-2026-10-07` beta header, and you have to ask your Anthropic account team for access. While that request is pending, a scheduled job that lists profiles with the filter gives you the current set of affected customers.